**Claude Code subagent files**

A subagent in Claude Code is a markdown file stored in `.claude/agents/` that defines an isolated assistant for a specific side task. The file has two parts. It opens with YAML frontmatter holding a name and a description, with optional fields for the model and for tool access. Below the frontmatter comes a body, and that body becomes the subagent's system prompt. Anthropic laid out this structure in its June 18, 2026 article "Steering Claude Code."